**Decision guide: does the MCP and A2A webinar for Claude on Vertex AI cover your question?**

A developer deciding whether to watch "Deploying multi-agent systems using MCP and A2A with Claude on Vertex AI" can check their question against its stated topics. In the title, MCP stands for Model Context Protocol and A2A for the Agent-to-Agent protocol.

*You want to know how the two standards relate.* One of the webinar's lessons explains how MCP and A2A complement each other.

*You need an MCP server running on Google Cloud.* Deploying one there is a listed topic.

*You have not yet written a server or client for either standard.* The session teaches how to begin building servers and clients for MCP and A2A from scratch.

*You are working toward production.* Advanced implementation patterns for production development are also taught.

*You want to see agents share context, delegate tasks or integrate tools.* These three capabilities are among those that the webinar shows the standards enabling between agents, through live demonstrations and real-world examples.

*You are looking for practice more than theory.* The focus is the practical implementation of multi-agent systems, meaning systems in which connected AI agents collaborate, built with MCP and A2A and with Claude on Vertex AI.

*You need to watch on your own schedule.* The webinar is offered on demand. Anthropic and Google Cloud present it together, and its overall theme is building AI agents and connecting them to work with one another.